The Claude apps gateway gained a warning about open requests in Claude Code 2.1.274, released September 17, 2026. A gateway replica sends 256 requests upstream at once, and the warning is raised when a replica has more requests open than that. The release also added a log line at gateway startup that shows this limit.